**Can a subagent have its own reasoning effort and permission mode?**

Q: Experienced with `ClaudeAgentOptions`, less so with subagents. Are effort and permissions configurable per agent in the Python Agent SDK?

A: Both are optional fields on `AgentDefinition`. `effort` sets the agent's reasoning effort and accepts either an integer or a named `EffortLevel`: `"low"`, `"medium"`, `"high"`, `"xhigh"` or `"max"`. On models that don't support it, `"xhigh"` falls back to `"high"`.

`permissionMode` sets the permission mode for tool execution inside the agent. Setting it doesn't guarantee that it is used, because the subagent inheritance rules decide when it applies.

```python
from claude_agent_sdk import AgentDefinition

agent = AgentDefinition(
    description="Reviews code changes",
    prompt="You are a code reviewer.",
    effort="high",
    permissionMode="plan",
)
```